**I've just added 8am MyCase to Claude. What's a good first thing to ask?**

The Claude marketplace listing for 8am MyCase, the plugin for 8am's MyCase legal practice management software, suggests three starter prompts. They use sample case names, which you would swap for your own. The first covers scheduling: "What's on my calendar this week, and which of my cases have deadlines coming up?" The second asks for a briefing: "Catch me up on the Johnson case: status, recent notes, open tasks, and what's been billed so far." The third works with a document: "Find the signed engagement letter for the Smith matter and pull out the fee terms." Document text extraction depends on your firm's MyCase plan, which bears on that last prompt.